**Q: How involved does the supervisor have to be? Are there different ways to set up a hierarchical agent system?**

Anthropic's "Building Effective AI Agents" guide lists three implementation variations for hierarchical systems, where a supervisor agent coordinates specialists. They differ in how they balance coordination overhead against response quality.

- Full orchestration systems keep complete supervisory control over both user interactions and task execution.
- Routing-focused implementations specialize in delegation decisions and may hand communication with the user over to specialist agents.
- Hybrid coordination approaches bring in supervisors selectively, depending on how complex the task is.

The supervisor's involvement can therefore be total, concentrated on delegation, or dependent on the task.